**"Resources" and "Resource Templates" in the MCP Inspector**

The MCP Inspector, a web-based tool for testing Model Context Protocol (MCP) servers, keeps the two resource types apart. Direct resources, which have static URIs like `docs://documents`, are listed in the main "Resources" section. Templated resources, which have parameters in their URIs like `docs://documents/{doc_id}`, appear under "Resource Templates". Clicking any resource tests it and displays the exact response structure that the server returns.